**Q: When a result arrives in the TypeScript Agent SDK, how can I tell whether some of the messages my user typed haven't been handled yet?**

Look at `queued_turn_count` on the `SDKResultMessage`. It reports how many of the messages you sent with `origin: { kind: "human" }` were still waiting at the moment Claude Code produced that result. The count is tied to that origin, so it describes messages your app sent marked as human. The field is optional and is declared on both the success and error forms of the result, so check that it exists before using it:

```typescript
if (message.type === "result" && message.queued_turn_count !== undefined) {
  console.log(`${message.queued_turn_count} message(s) still waiting`);
}
```